Even with a local plugin path dependency, adding the Zoom Video SDK Android dependencies to the host app module is the fix for one Flutter build failure. They go in `android/app/build.gradle.kts`, or in its Gradle Groovy equivalent. The symptom is a build that fails in generated plugin registration with `us.zoom.sdk.ZoomVideoSDKDelegate` missing. The partner-built Zoom plugin for Claude documents this in its Flutter troubleshooting guide as the Android compile error `ZoomVideoSDKDelegate not found`.